`claude_project_reported` is the type of a Claude Compliance API activity that records that a Claude project was reported. It is among the activities listed by `GET /v1/compliance/activities`, where its object is called `ClaudeProjectReported`. The project in question is identified by `claude_project_id`, a string holding the project's tagged ID, for example "claude_proj_01HX...". The activity also has an `actor`, plus optional `id`, `created_at`, `organization_id` and `organization_uuid` fields.